A university library's developers already operate their own search service and would like Claude Desktop on third-party (3P) to query it, without signing up with Brave, Tavily or Exa.

The built-in web search supports this. In the `websearch` entry of `managedMcpServers`, they set `provider` to `custom` and `customUrl` to the address of the server they run:

```json
{
  "managedMcpServers": [
    {
      "name": "Web search",
      "server": "websearch",
      "provider": "custom",
      "customUrl": "https://search.internal.example.com/v1/search",
      "headersHelper": "/opt/org/bin/search-headers",
      "toolPolicy": { "web_search": "allow" }
    }
  ]
}
```

`headersHelper` names an executable that prints the auth header as a flat JSON object to stdout, and for `custom` that header is whatever their search server expects. The path shown is for macOS and Linux. Because search runs in the desktop app, their firewall and proxy must allow the host of `customUrl`.